`NO_PUBKEY BAA929FF1A7ECACE` from `apt update`, while installing the beta Claude desktop app on Linux, points to a signing key that is absent or incorrect. The key belongs at `/usr/share/keyrings/claude-desktop-archive-keyring.asc` and is fetched from Anthropic as follows; silence means it worked, while a `curl:` error means it didn't.

```bash
sudo curl -fsSLo /usr/share/keyrings/claude-desktop-archive-keyring.asc https://downloads.claude.ai/claude-desktop/key.asc
```

This file is the signing key for the Claude Desktop apt repository.